When a Unity app using the Zoom Video SDK fails right away on joining a session, there are two things to suspect. Either the session token is invalid or expired, or the session fields (`sessionName`, `userName`, role type) do not match. That diagnosis comes from the "Fast Decision Tree," step 7 of the Video SDK Unity 5-Minute Preflight Runbook in the partner-built Zoom plugin for Claude.